An architecture firm's assistant keeps waiting for an energy simulation that already ended. The log explains it. Claude answered the "simulation started" result with an empty response, the app dropped that response, and the code glued the outcome onto the old text: "Run 58 is still running. Run 58: passed."

For async tools on the Claude Messages API, the first result with `status: "running"` should be replaced here. After a left-out response, if the last `user` message holds the call's first running result and a final result arrives, the block becomes the new result alone, keeping an identifier such as the run ID:

```json
{ "type": "tool_result", "tool_use_id": "toolu_01", "content": "Run 58: passed, annual heating load within target" }
```

The API does accept one block with both texts. However, wording that says the work is still running can lead Claude to call the `wait` tool and not report the outcome.